**Our Claude agent resends the same tool definitions and a growing chat history on each turn, and we need more throughput. Is asking for a limit increase the only route?**

Try prompt caching first. The Claude API's default input tokens per minute (ITPM) limits skip tokens read from the cache, so effective caching can substantially raise real throughput while your rate limits stay where they are. Both things you mention are good candidates: tool definitions and conversation history. So are system instructions and prompts, and large context documents.

To check whether the caching is working, open the Usage page in the Claude Console (`platform.claude.com/spending/api-usage`) and watch your cache hit rate. Use that number to tune the strategy as you change what you cache.